`client.beta.files.upload` is the Python SDK call that prepares an input file for a Claude Managed Agents session. It takes a file object opened in binary mode through its `file` parameter and returns an object whose `id` identifies the upload. That ID is the value a session references when it is created.

```python
import anthropic

client = anthropic.Anthropic()

with open("data.csv", "rb") as f:
    file = client.beta.files.upload(
        file=f,
    )
print(file.id)
```